**Automatic escalations surfaced by diligence**

Automatic escalations are triggers listed under `## Enforcement posture` in the practice profile of Anthropic's ip-legal plugin, such as a customer, a bigger counterparty, a patent matter or a press-attracting matter. When counterparty diligence in the cease-desist skill surfaces one of them, the skill routes the matter to the approver named in the profile. That approver signs off before drafting, not after, and Claude is told not to draft until the sign-off on going forward has been given.